Opening apps, navigating a browser and running tools directly on a person's screen are what Anthropic's computer use feature allows Claude to do. The person keeps a view of the activity and may halt it at any step, and Claude is designed to request permission for each application before accessing it. Claude Code and Claude Cowork both offer computer use at research preview status.